Sandboxes in a self-hosted Claude Managed Agents cluster fail their startup checks under the egress gateway when they can reach node-level DNS, so disable it on sandbox nodes first. Network policies of yours that permit cluster DNS must also leave sandboxes out, and Azure Kubernetes Service clusters have their own requirements for `gateway` mode to satisfy. Handle whichever of these apply before you turn on the Kubernetes egress proxy, `cma-egress`.